**We run Claude agents in Python, PHP, and Ruby. Which ones need failure logging inside the tool functions?**

The PHP and Ruby ones do. Among Anthropic's SDKs with the beta tool runner (the helper that runs your tools when Claude calls them), only Python records a failed tool for you: an unhandled exception gets logged in full, stack trace included, through the standard `logging` module.

PHP, Ruby, TypeScript, Java, Go, and C# log nothing about a failed tool. In those languages, catch the exception within the tool function, write it to your log, and then return a result or rethrow. The error result that the runner sends to Claude won't replace that log, since it carries the exception's message without the stack trace.